Value types in a Claude Desktop profile for Claude for Government depend on the platform. The macOS and Windows profiles take every value as a string, and that rule covers `true` as well. The Linux managed settings file takes native JSON types. The key `disableDeploymentModeChooser` shows the difference.

macOS:

```xml
<key>disableDeploymentModeChooser</key>
<string>true</string>
```

Windows `.reg` file:

```text
"disableDeploymentModeChooser"="true"
```

Linux JSON:

```json
"disableDeploymentModeChooser": true
```